**Troubleshooting Guide for `/code-review`**

`/code-review` is the pull request (PR) review command of the Code Review Plugin in Anthropic's claude-plugins-official repository. Find the symptom below and follow the checks that the plugin's README gives for it.

**The review flags issues that aren't real.** Each issue receives a confidence score from 0 to 100, and the README notes that the default threshold of 80 already filters most false positives. Make CLAUDE.md, the repository's guideline file, more specific about what matters. Also consider whether the flagged issue is actually valid.

**The command runs but no comment appears.** Reviews are skipped when any of these is true:

- The PR is closed.
- The PR is a draft.
- The PR is trivial or automated.
- The PR already has a review.

If none applies, it may be that no issue scored 80 or higher, in which case no comment is needed.

**Code links don't render correctly in GitHub.** Links have to follow this exact format:

```
https://github.com/owner/repo/blob/[full-sha]/path/file.ext#L[start]-L[end]
```

The commit SHA must be the full one, not an abbreviation. The `#L` notation is required, and the line range must include at least 1 line of context.

**Commands from `gh`, the GitHub CLI, fail.** Install the CLI (this command is for macOS) and authenticate:

```bash
brew install gh
gh auth login
```

After that, verify that the repository has a GitHub remote.